An IT administrator writes a Rust tool to manage his company's Anthropic organization, types `client.organization()`, and finds that the method isn't available. Messages to Claude work fine from the same project. The cause is a compile-time switch. In Anthropic's Rust SDK, the `anthropic` crate (public beta), the Admin API sits behind the `admin` Cargo feature, which is not enabled by default. He adds it explicitly:

```sh
cargo add anthropic --features admin
```

With `admin` on, three entry points become available: `client.organization()`, `client.beta().organization()` and `client.beta().compliance()`. The default features are only `rustls`, `log` and `managed-agents`, so a plain `cargo add anthropic` never includes these methods. He should also remember that items in the crate's `beta` modules may change in a minor release.